# Upgrade checklist: moving to Claude Code 2.1.329 or 2.1.330

Version 2.1.329 was released on November 19, 2026, and 2.1.330 on November 20, 2026. Run `claude --version` first, because item 1 depends on the answer.

1. **Gateway output limit.** On 2.1.329, the automatic retry at the limit named in a `max_tokens` error (added in 2.1.326) was gone. Behind a gateway whose model takes fewer output tokens, the advice was to set `CLAUDE_CODE_MAX_OUTPUT_TOKENS` to that limit. Version 2.1.330 brought the retry back for a `max_tokens` above a model's or gateway's limit.
2. **Saved scheduled tasks.** Since 2.1.329, most tasks that earlier versions saved must be scheduled again in new signed-in sessions; `--resume` of their own session still runs them. 'Exit and stop tasks' was changed to end a session's scheduled tasks so that resuming does not run them, unless you exit while Claude is responding.
3. **Self-hosted runner paths.** Update rules and volumes for repositories with unusual characters in their address path, because 2.1.329 clones them into a new folder and leaves the old clone in place. A second host name's clone of the same owner/name goes under `_repos/clones/<host>/` in the base folder, without moving any clone.
4. **Computer use on macOS.** Version 2.1.329 adopted newer safety rules that refuse some actions and reduce access for some apps, and it abandons an app launch still unfinished after 30 seconds.
5. **VS Code extension.** Command output in 2.1.329 began showing hidden characters and control sequences, other than plain colors, as symbols, so Persian, Khmer, Lao, Sinhala and Malayalam text can look broken or out of order. After a declined trust prompt, a Review trust line restores the prompt without a window reload.